**New to maintenance data here. Why would Claude for Manufacturing care so much about the little comments techs type when they finish a job?**

Those comments are close-out notes, the prose a technician writes when closing a maintenance work order. The reference for the breakdown-diagnosis skill calls them the highest-value input in the whole Claude for Manufacturing plugin. Its example is "Bearing was hot, replaced, coupling was misaligned again." That one sentence holds a diagnosis, a repair, and a recurring root cause nobody has acted on. The reference argues that such a note comes from the person with hands on the machine, that it is the most honest record in the plant, and that nobody has ever aggregated these notes: each sits in a text field and is read once, by its author.